**Fewer tool calls than expected, with no error**

An application that expects two tool calls from the Claude API may receive only one and see no error. On models later than Claude 5.5, this can be the result of a mismatched call under strict tool use, the mode that `strict: true` turns on to enforce a tool's JSON Schema. The mismatch takes one of two forms: the input departs from the schema, or the call names a client tool that is absent from the request.